Rafael is organizing drop-in help sessions for his QA colleagues and doesn't want anything sent in his name that he hasn't read. The Champion Kit plugin for Claude Code has instructions that say never to send a message to anyone. Any note or invite it prepares is a draft, which Rafael edits and sends himself.

There is one exception: the calendar event for office hours, set up with `/champion-kit:office-hours`. That event is created under three conditions. It uses only Rafael's own calendar connector, it's created only after he approves the exact event, and it includes only the people he names.